A Zoom Team Chat bot that wants to set up state for a new account, such as initializing a database, or to send a welcome message, needs a signal that it was just added. The Zoom plugin (partner-built, in Anthropic's knowledge-work-plugins repository) points to the `bot_installed` webhook event for this, whose payload holds `accountId`, `userId` and `timestamp`. In the example handler from the plugin's webhook guide, the setup work is marked optional, and the function answers Zoom with a 200:

```javascript
async function handleBotInstalled(payload, res) {
  console.log('Bot installed for account:', payload.accountId);
  
  // Optional: Initialize database, send welcome message
  // await initializeBotForAccount(payload.accountId);
  
  return res.status(200).json({ success: true });
}
```